**Q: I'm new to this and don't know the file format for Claude skills. If I just describe what I want, what will skill-creator make for me?**

A plain-language description is enough to start from. Anthropic's Complete Guide to Building Skills for Claude lists three things that skill-creator, its skill for building other skills, does at the creation stage. It generates skills from natural language descriptions. It produces a properly formatted SKILL.md file with frontmatter. It also suggests trigger phrases and structure, where triggering means the skill loading in response to a request. You can begin with the guide's prompt: "Use the skill-creator skill to help me build a skill for [your use case]".